Priya, a solo developer building a meeting-scheduling tool for tutors, is filling in her app's settings and is tempted to ask for broad admin access so she never has to come back for more. The Marketplace Publishing & ISV Guide in the partner-built Zoom plugin, kept in Anthropic's knowledge-work-plugins GitHub repository, advises the opposite: request only the minimal scopes the app needs. A scope is a named permission that an app asks for through OAuth. The guide contrasts a good list with a bad one:

```javascript
// Good - specific scopes
const scopes = [
  'meeting:read',
  'meeting:write',
  'user:read'
];

// Bad - overly broad
const scopes = [
  'account:read:admin',
  'account:write:admin'
];
```

The choice affects whether Priya's app gets published, because the same guide lists excessive scopes among the common reasons Zoom Marketplace apps are rejected.